Priya manages the website for a regional chain of garden centres, and she wants help from Claude with her search reporting. Before adding anything built by an outside company, she asks two questions: who made it, and has anyone confirmed that the maker is who they say they are?

The Claude marketplace listing for Search Console Skills - Automations.app answers both. The plugin is made by Automations.app and appears in two categories, Marketing and Websites. Its developer tier is Verified. According to the listing, Verified plugins come from developers whose identity Anthropic has verified, so the label speaks to who the developer is. Priya can find these details on the plugin's marketplace page, which also carries an "Add to Claude" link.